A chief financial officer suggests handing the other side one email from the company's lawyer because it helps the company's story. The litigation counsel advising him needs to explain why one email might not stay one email.

The privilege-log-review skill in Anthropic's claude-for-legal repository (litigation-legal plugin) explains that waiver doctrine differs by privilege type. Attorney-client privilege waiver is often broad: subject-matter waiver can sweep in related communications on the same topic. Giving up the helpful email could therefore reach other exchanges with counsel about that subject. Work-product waiver, by the skill's account, is narrower.

These are general tendencies, which is why the skill says "often" for attorney-client waiver. It tells Claude to confirm the forum's waiver doctrine for each privilege claimed before recommending production of anything, and counsel makes the final call.